# Questions from agent builders about MCP Tasks

**My supervisor agent delegates work to sub-agents over the Model Context Protocol (MCP). Which part of MCP is relevant?**
Tasks is. It is MCP's existing foundation for durable asynchronous execution, offered as the `io.modelcontextprotocol/tasks` extension. Supervisor/sub-agent patterns depend on Tasks and on task completion notifications, and so do agent-as-tool and remote-agent patterns.

**Where is Tasks specified?**
The specification is SEP-2663: Tasks Extension, where a SEP is a proposal document for the MCP specification.

**Which group develops it?**
The MCP Tasks and Events Working Group (WG) does. Continuing the development of Tasks is one of its two missions, and defining how servers proactively notify clients of state changes is the other.

**Is that also the group that evaluates my agent use case?**
It is not. Evaluation of agent-backed MCP use cases belongs to the Agents IG, a separate MCP group.

**Who is looking at an Agents Extension?**
Evaluating a possible Agents Extension is likewise the Agents IG's job, and it is out of scope for the Tasks and Events WG.

**How do the two groups work together, then?**
The Agents IG provides use cases and requirements. The Tasks and Events WG owns the protocol surface. If a remote-agent scenario depends on a task completion notification, the scenario is Agents IG material, and the way the protocol expresses that notification falls to the WG.